An engineer building a tool that flags posts for removal asks the legal team for "the form to fill in" so that he can ship by Friday. The privacy counsel wants to explain that the review is something else.

The `aia-generation` skill, in the ai-governance-legal plugin of Anthropic's anthropics/claude-for-legal repository, offers the wording she needs. According to the skill, an AI impact assessment "is a documented decision, not a form." It answers five questions: what the AI system does, how it reaches its outputs, who is affected if it is wrong, what the oversight is, and whether it is okay to deploy. The skill structures that conversation, running its intake conversationally rather than as a form, and then writes the result in the team's own format, learned from the seed impact assessment during the cold-start interview.